**We told Claude "only answer questions about the user's bookings," and testing looks fine. Can we claim the non-promptable classification?**

Not on that basis. A system prompt alone isn't enough to make an offering non-promptable. The classification, which applies when you serve your own customers ("end customers") with Enterprise Frontier Safeguards (EFS) or, on certain models, zero data retention (ZDR), credits a limit on instructions or output only when your product enforces it with guardrails.

Answers restricted to a customer's own bookings are a valid kind of limited output, so your design goal is workable. What's missing is enforcement. If you can't tell whether your guardrails are sufficient, describe them to your Anthropic account team before going live, and treat the offering as promptable until you hear back.